**`Pane`, `AbovePrompt` and other render sites on all three apps**

`Pane`, `AbovePrompt`, `UserMessage`, `AssistantMessage`, `ToolUse`, `ToolResult`, `ToolGroup`, `AskUserQuestion` and `Spinner` are Claude Code mod render sites, values of `e.component` in a `ui.render` hook, that render on Terminal, Desktop and VS Code. `AbovePromptList`, the stack of `AbovePrompt` rows, covers the same three apps and needs Claude Code v2.1.323 or later. `CommandOutput` also renders on all three, but in VS Code it needs v2.1.333 or later of the extension.